Marcus manages a billing company that processes claims on behalf of several clinics. His firm treats no patients, so he assumes Claude's healthcare option is meant only for hospitals and doctors.

The HIPAA-ready Claude Enterprise offering is designed for HIPAA-covered entities and also for their business associates. Its intended audience includes healthcare providers such as hospitals, clinics, and physicians; health plans and insurers; healthcare data processors; business associates that handle protected health information (PHI) on behalf of covered entities; and other HIPAA-regulated entities. A company like Marcus's that handles PHI for clinics is among those it serves. If his staff will process PHI through Claude, the firm needs this offering with a Business Associate Agreement (BAA). It requires an Enterprise plan, either self-serve or sales-assisted.